**I start Claude's reply for it by ending my messages list with a partial assistant message. Will that keep working when I move from Claude Opus 4.5 to Claude Opus 5.6?**

No. The technique you describe is called prefill: the request's final turn is an assistant turn that you wrote yourself. Claude Opus 5.6 answers any Messages API request that ends this way with a 400 error. Code coming from Claude Opus 4.5 or Claude Opus 4.1 has two replacements. One is structured outputs, the feature that lets you supply a schema for the response. The other is to put instructions in the system prompt describing the reply you want. Either way, remove the trailing assistant turn.